The Validate External Key endpoint of the Claude API (beta organization API) uses the HTTP method `POST` and this path:

```
POST /v1/organizations/external_keys/{external_key_id}/validate
```

The `{external_key_id}` placeholder is replaced with the ID of the External Key to be checked. Calling the endpoint validates that key's config against the customer's KMS by means of an encrypt/decrypt roundtrip.